Two different access tokens can require two separate caches for an MCP server's resource list. The Model Context Protocol 2026-07-28 schema lets a server restrict a `resources/list` response so that reuse is permitted (MAY) only inside the authorization context that fetched it, while sharing a cache between contexts is forbidden (MUST NOT). This restriction mirrors HTTP `Cache-Control: private` and is expressed by giving the `cacheScope` field of `ListResourcesResult` the value `"private"`.